**Do I need a watcher that disables Claude each time someone adds it to another Slack channel?**

*We completed the off-by-default setup for Claude Tag last week.*

You don't need one for that. After the steps that turn Claude Tag off by default, a channel that Claude is invited to later inherits the off default, so Claude stays off there.

Those steps include more than turning off **Enable Claude Tag in Slack**. They also include turning on read-only mode and clearing `enabled` on each workspace and unapproved channel that stores `true`. When a new channel is approved, set it up with `enabled` set to `true` through the Claude Tag API, which is in beta for Claude Enterprise organizations only.